**`kubectl get sandboxes` by session label**

This query tells whether a deleted session of self-hosted Claude Managed Agents still holds its volume:

```bash
kubectl -n cma get sandboxes -l anthropic.com/session-id=<session-id>
```

Use it when the dispatcher's log, which reports such sessions every 5 minutes, omits the session both on a first search and on a second one 5 minutes later. Empty output means the volume is gone. A listed sandbox means cleanup moves on to confirming that the session is really deleted. `sandboxes` applies to GKE; on any other cluster, volume cleanup commands take `sandboxclaims`.